The Claude API error type `"billing_error"` corresponds to HTTP status 402. It signals a billing or payment problem, and it is not retryable. In the SDKs, this string is what the error type accessor returns for such a response: `.type` in Python, TypeScript, Ruby and PHP, `.errorType()` in Java, and `.Type()` in Go.

```python
except anthropic.APIStatusError as e:
    if e.type == "billing_error":  # HTTP 402
        ...
```